Terraform can appear to ignore a login or federation profile and act on the Claude API with a different credential, without any warning. With the beta `anthropics/anthropic` provider, this happens when the provider block leaves `profile` unset and the shell exports a key or token, because those variables outrank all profiles. Setting `profile` in the block stops the override. The two variables to check are `ANTHROPIC_API_KEY` and `ANTHROPIC_AUTH_TOKEN`.